A retrieval pipeline that merges results from a vector index and a BM25 index (hybrid search) doesn't have to hand back the merged list as it stands. The list can first go to an LLM, Claude for example, so that the model puts the candidates in a better order, and doing so can raise retrieval accuracy significantly. Because this work happens after the search has finished, it counts as post-processing. The name of the technique is re-ranking, and Claude Academy covers it in its Vertex AI course.